Tomasz is building a study helper for apprentice electricians with the Claude API. He pastes a training handout and the apprentice's question into one long string and asks Claude to mention where it found things. He wants real quotes with their positions instead.

The feature he needs is citations, and it depends on how the message is built. A message is a list of blocks. The question belongs in a text block, which carries plain text. The handout belongs in a document block, which carries a document such as a PDF or plain text. Adding `"citations": {"enabled": True}` to the document block turns citations on. In Python, the blocks look like this:

```python
[
    {
        "type": "document",
        "source": {
            "type": "text",
            "media_type": "text/plain",
            "data": handout,
        },
        "title": "Training handout",
        "citations": {"enabled": True},
    },
    {"type": "text", "text": "Which tools do I bring on day one?"},
]
```

If he later sends several document blocks, each one needs the field.